**Worked example: reading `sources` on a Claude Tag workspace**

A call to the Claude API's beta endpoint `GET /v1/organizations/claude_tag/slack_workspaces?include_inherited=true` returns workspace objects whose `sources` member explains where each value in `settings` originates. Suppose part of one object looks like this, with an illustrative identifier:

```json
"sources": {
  "enabled": {"type": "slack_workspace", "slack_workspace_id": "slws_example"},
  "environment_id": {"type": "default"},
  "model": {"type": "slack_default"},
  "instructions": [
    {"type": "slack_default"},
    {"type": "slack_workspace", "slack_workspace_id": "slws_example"}
  ]
}
```

Here `enabled` comes from a workspace of the organization, named by its `slws_` identifier. No level sets `environment_id`, so the built-in default is in force. The `model` value comes from the organization's Slack defaults, and no identifier accompanies it because those defaults have none.

Only `instructions` is an array. It lists each contributing level broadest first, which is also the order of the joined text, so the defaults' text precedes the workspace's text. An empty array would mean that nothing contributes. The other members, including `guest_policy` and `reply_mode`, hold a single `BetaClaudeTagSettingSource` or null.

Three further source types concern channels:

- `slack_channel` means the addressed channel itself, with a `slack_channel_id` starting `slch_`.
- `slack_parent_channel` means the channel from which a code channel was started, also with a `slch_` identifier. A parent supplies `instructions` and `environment_id` and nothing else.
- `slack_grid_channel` means the addressed channel as set up under a different workspace of its Slack Enterprise Grid. Its `slack` field holds Slack's identifiers for the channel under that other workspace. A channel shared across the Grid has the same Slack channel identifier in each workspace that sees it.